# Worked example: an interrupted setup of the law-student plugin

Suppose a 2L installs the law-student plugin from Anthropic's claude-for-legal repository and runs `/law-student:cold-start-interview`. The steps below follow what the skill instructs Claude to do.

The opening is a preamble limited to 3-4 short lines. It identifies `law-student` as being for law students studying for class or the bar and names `/legal-builder-hub:related-skills-surfacer` for anyone whose area is different. The student stays and picks the full setup.

Imagine Claude has one question with 5 subparts. The skill counts it as 5 questions, above the limit of 2-3 answerable prompts per turn, so it has to be spread over several turns. Each turn should be answerable without scrolling, in structured tap-through form where possible.

When a question calls for more than a sentence and the answer is probably written down, Claude's default ask is "Paste a link or a doc, or give me the short version". The skill treats making someone re-type existing text as failing an interviewer's first job.

Partway through, the student says "let me come back to this" ("pause" or "stop" also works). Claude saves a partial configuration to `~/.claude/plugins/config/claude-for-legal/law-student/CLAUDE.md`, marks unanswered fields `[PENDING]` (a different marker from `[PLACEHOLDER]`), and puts this comment at the top:

```
<!-- SETUP PAUSED AT: [section name] — run /law-student:cold-start-interview to resume -->
```

On the student's next run, Claude offers to pick up where things stopped or to start over, and it does not re-ask answered questions.

Later the student wants to revise one part and uses `/law-student:cold-start-interview --redo <section>`. A classmate who chose quick setup can move to the whole interview at any time with `/law-student:cold-start-interview --full`.